**`Agent descriptions are over the 15.0k-token limit`**

`Agent descriptions are over the 15.0k-token limit` is a configuration warning in Claude Code. It appears when agent descriptions exceed the limit that Claude Code places on them, which is 15.0k tokens. Since the CLI, the Desktop app and cloud sessions all wrap the same Claude Code CLI, the warning applies across the three.